`cache_control`, the Claude API marker for a prompt cache breakpoint, cannot be placed on a `role: "system"` message that has `clear_at: "next_user_message"` (beta `mid-conversation-system-clear-at-2026-08-21`, on models and platforms with mid-conversation system messages). Such a one-turn message is not cache-eligible, and the request returns a 400 error. The breakpoint belongs on the preceding user turn.

```json
"messages": [
  {"role": "user", "content": [
    {"type": "text", "text": "Continue the task.", "cache_control": {"type": "ephemeral"}}
  ]},
  {"role": "system", "content": "Be brief.", "clear_at": "next_user_message"}
]
```